**One export fixed my SDK script. Why did the shell script need an edit?**

*We're moving two scripts to a self-hosted Claude Managed Agents server. The Python one switched over with an environment variable. The other is plain cURL and didn't.*

They find the server in different ways. The official SDK and the `ant` CLI read the server address from `ANTHROPIC_BASE_URL`, so this redirects them (the address shown is the quickstart stack's):

```bash
export ANTHROPIC_BASE_URL=http://127.0.0.1:8400
```

A raw HTTP request goes to whatever URL you wrote. Wherever your cURL script says `https://api.anthropic.com`, replace it with `$ANTHROPIC_BASE_URL`.

All three clients (SDK, cURL and `ant`) can call the self-hosted server, which has the same API as the hosted Managed Agents service. Each must also authenticate with your server API key instead of a Claude API key.